HTTP Basic authentication calls for a username and password pair, and a Claude Tag Bundle credential for such a service must supply both fields. Leaving `password` out isn't an option, but `""` is a valid value for it. The `username` field is where some services want their API key. With the beta Claude Tag API, which serves Claude Enterprise organizations only, the matching `auth.type` is `basic`.